**Compliance API: the record of outside federation rule changes**

The Compliance API records two kinds of change that people can make to a federation rule outside the Anthropic Terraform provider, along with who made each one. The first is disabling the rule in a workspace that an `anthropic_federation_rule_workspace` names, which Terraform shows in the next plan and reverses in the next apply. The second is enabling the rule in another workspace, which Terraform leaves in place and a plain `terraform plan` doesn't report.